A permissions gap on the host can stop a self-hosted worker in Claude Managed Agents (beta) from mounting a memory store: the operating system user running the worker isn't allowed to make new directories under `/mnt/memory`. You can recognize it by two phrases in the worker's log, `the worker host must make this mount path writable` and `cannot create the memory store's folder`. On macOS, use the separate macOS host preparation. Elsewhere, the remedy is to create `/mnt/memory` and `chown` it to that user.